**Q: I'm setting up Claude Desktop on 3P for the first time and there's a field called "Organization UUID". Is it some kind of credential? Where do I get one?**

You generate it yourself, and it is not a credential: Claude Desktop on 3P (third-party deployments) does not use it for authentication. The field is the configuration key `deploymentOrganizationUuid`, a string available since version 1.2581.0.

The UUID has two jobs. It tags telemetry so that Anthropic support can find your organization's events, and it is the value under which users' local data is stored. If you manage the deployment through the Admin Console, the value is set automatically. Pick it once, because sessions, skills and plugins stored under one value do not move when the value changes.